The "Interactive" badge in Claude's Connectors Directory marks interactive connectors, which display live apps inside a conversation. Connectors with this capability include Amplitude for viewing and interacting with analytics dashboards, Asana for managing tasks and project boards, Box for working with documents and files, and Canva for creating and editing designs. The list also includes Clay for managing contacts and outreach, Figma for reviewing and annotating designs, Hex for exploring data and notebooks, and Slack for drafting and sending messages.